Which platforms let an agent session authenticate with credentials that were registered ahead of time for a specific user? The Claude API does, Claude Platform on AWS does, and so does Claude Models on Google Cloud (Anthropic managed). All three provide the capability in beta, and the route is the same in each case: the Managed Agents API. The Claude Managed Agents feature that supplies it is vaults.